An organization can make Claude Code disregard the MCP servers defined in `.mcp.json` and `~/.claude.json`. Four groups survive that block: claude.ai connectors, servers passed with `--mcp-config`, servers from `managedMcpServers`, and plugin servers, except those from skills-directory plugins, which are plugin folders under `~/.claude/skills/` or `.claude/skills/`. Where `managed-mcp.json` is deployed as well, its exclusive control determines the servers that load. The block comes from naming the MCP surface in the managed setting `strictPluginOnlyCustomization`:

```json
{ "strictPluginOnlyCustomization": ["mcp"] }
```